# Flashcards: Predict the Claude API's Response

These cards cover tool loops that use thinking. Adaptive thinking means Claude reasons when the situation calls for it; extended thinking is the deprecated type. `tool_choice` governs whether a tool call is forced.

**Card 1.** Extended thinking, `tool_choice` set to `tool`.
*Back:* A 400 error. `any` fails the same way.

**Card 2.** Extended thinking, `tool_choice` set to `none`.
*Back:* It works, as does `auto`. Adaptive thinking accepts both values too.

**Card 3.** The app needs a guaranteed shape for a tool's input or for the answer while Claude thinks.
*Back:* Use strict tool use or structured outputs.

**Card 4.** Extended thinking with no beta. Where does thinking show up?
*Back:* Always ahead of the first tool call. Thinking after a tool result requires a beta.

**Card 5.** Adaptive thinking, and a tool returns a result that needs interpreting.
*Back:* Claude can think after the result when it calls for that, on every model that has adaptive thinking. It can also think before the first call when the request warrants it.

**Card 6.** Code swaps two thinking blocks before returning the assistant message with a tool result.
*Back:* A 400 error, because the order changed.

**Card 7.** Code shortens the text of one thinking block, or sends back only part of a run of them.
*Back:* A 400 error in either case.

**Card 8.** Code returns the `thinking` blocks and omits the `redacted_thinking` blocks.
*Back:* The turn is incomplete, and the request can get a 400 error.